**Q: After pausing an agent on a self-hosted Claude Managed Agents server, how do I confirm in Python that it took effect, and see which sessions were involved?**

Retrieve the agent, print its status, and list its sessions with the Python SDK's beta methods:

```python
client = Anthropic()

agent = client.beta.agents.retrieve("agent_local_011CYm1BLqPXpQRk5khsSXrs")
print(agent.to_dict().get("status"))

for session in client.beta.sessions.list(agent_id=agent.id, include_archived=True):
    print(session.id, session.environment_id, session.status)
```

Run it with your agent's ID, and repeat until the agent's `status.type` is `paused`. That usually takes no more than 30 seconds.

The session list depends on who you are, because only an administrator sees all of the agent's sessions. The server API key counts as an administrator. If you use a non-administrator creator's token, the list can be incomplete.